`agent.tools` and `agent.mcp_servers` are replacement lists in Update Session, the beta Claude Managed Agents endpoint on Amazon Bedrock (`POST /anthropic/v1/sessions/{session_id}`). Each works by full replacement: whatever array the request provides becomes the new value. An empty array or null clears the list, while omitting the field preserves it. Both can be updated only while the session is not running.

```json
{"agent": {"tools": []}}
```

That body clears the session's tools and, because `mcp_servers` is omitted, keeps the current MCP servers.